**`disableDirectMcpSkills` in Claude Code**

`disableDirectMcpSkills` is a managed setting that governs skills supplied by MCP servers in Claude Code on Bedrock, Vertex, Foundry and other clouds. Version 2.1.347 (December 14, 2026) added those skills on these platforms as a beta feature, available only if an admin sets `disableDirectMcpSkills` to `false` in managed settings. Even with the setting at `false`, the skills are not available in `claude -p`.